The implementation best practices for `str_replace_based_edit_tool`, the text editor tool that lets Claude view and modify files through the Claude API, number five. Provide clear context about which files to examine or which issues to address. Be explicit about file paths. Create backups before editing, especially for important or production code. Handle unique text replacement carefully, so that the `str_replace` command changes text only when the old text matches exactly one location. Verify changes afterward by running tests or checking that the code still works as expected.